**When Claude says it has no tool for a connector task (Enterprise)**

A Claude Enterprise member asks Claude to use a particular connector tool, and Claude answers that it has no tool for the task. The connector itself may still be in the connector menu, because one granted tool is enough to list it; only blocked connectors are left out. Opening connector settings shows a blocked tool grayed out and marked "This tool is not enabled for your role. Contact your administrator." These are the signs of a block set by the connector permissions of the member's custom roles.